**Five mistaken beliefs about offering Enterprise Frontier Safeguards**

Each claim below is wrong for a company that offers Enterprise Frontier Safeguards (EFS) to its customers on Claude Platform.

**"A Business Associate Agreement (BAA) with Anthropic extends to the EFS workspace."** It doesn't. EFS is not a HIPAA-eligible service and falls outside the BAA. Protected health information (PHI) must never be sent to a workspace that uses EFS, and the rule also covers PHI sent on a customer's behalf.

**"Anthropic's reviewers keep looking at flagged activity as before."** Enabling EFS on a new or existing workspace turns off Anthropic Human Review, an Anthropic team's review of what safety monitoring finds. As a result, Claude Code data sharing in the Development Partner Program ends across the whole organization.

**"Running agents carry on, and only new ones are blocked."** New Claude Managed Agents sessions are one of the features that the workspace refuses, and existing sessions stop taking new messages too.

**"One workspace can serve everyone."** A customer who isn't eligible for EFS needs a different workspace, created before you serve them, with EFS off and Human Review on. Models that require 30-day data retention need the **Anthropic managed** card there. That card is the Claude Console's choice for storage run by Anthropic.

**"Testing can start the moment the workspace exists."** Test requests wait until Anthropic has approved your first user profile. You get that approval by onboarding your first customer or by using one user profile for your whole application.